Which file does the macOS Video SDK skill in the Zoom plugin for Claude start from? The entrypoint is `SKILL.md`. A second document beside it offers preflight checks to run before deep debugging, but that document is only recommended as an operational convention, and the skill does not require it. This optional file is the Video SDK macOS 5-Minute Preflight Runbook, kept in Anthropic's knowledge-work-plugins GitHub repository.